`ask-caisey.md`, the file in Anthropic's Claude for Financial Advisors plugin that governs reads of CAIS, tells Claude to leave unanswered any question that CAISey, CAIS's assistant, puts at the end of an answer. Offers of more detail or of another search fall in this group. The only question a read replies to is the one in which CAISey lists matching households and asks which is meant.